**What does Python code for the Claude message thread helper look like, and when does it actually call the API?**

Message threads are a beta Messages API feature that briefly keeps a conversation on the server, and the Python SDK's helper manages one for you. Constructing it with `client.beta.messages.thread(...)` sends no request. Calls happen on each `thread.send(...)`, which returns a message whose `content` blocks you read as usual.

```python
client = anthropic.Anthropic()

thread = client.beta.messages.thread(
    model="claude-opus-5-6",
    max_tokens=1024,
    cache_control={"type": "ephemeral"},
    system="You are a cooking assistant.",
)

thread.send({"role": "user", "content": "I want to bake bread."})
second = thread.send({"role": "user", "content": "How long should it rise?"})

for block in second.content:
    if block.type == "text":
        print(block.text)
```

The first `send` creates the thread, and the second continues it with only the new message.